**The Community label and tool access in Claude**

The Community label marks a third-party connector that Anthropic screened but hasn't reviewed in depth. It does not limit the connector's tools after a user connects it: those tools have the same capabilities and access as the tools of any connector the user grants. A connector's label can affect other things, such as directory display and whether an MCP App's embedded websites and entry points are available, but a Community connector's tools don't run with reduced access.